**Why a browser may show no Trusted Devices prompt in Claude Code Remote Control**

A member opens a Claude Code Remote Control session in Chrome with **Require trusted devices** turned on and sees no request to sign in or enroll. One explanation is that the browser has bound the claude.ai sign-in to a key kept on that computer, and claude.ai has accepted the key as meeting the Trusted Devices requirement. Prompts might stay away for as long as the browser continues to prove possession of the key. Only some browsers can do this, and the technology behind it is called Device Bound Session Credentials (DBSC).